**Q: Why does each skill made with ppt-template-creator list its placeholder numbers? Can't I reuse them from another company's template?**

Those numbers are the placeholder `idx` values, which python-pptx exposes as `placeholder_format.idx`, and they are template-specific. For that reason the ppt-template-creator skill, in Anthropic's anthropics/financial-services repository, requires generated skills to document placeholders by idx. Values taken from a different template can't be assumed to match. The SKILL.md template has a placeholder mapping table for a layout, where the brackets are filled in from analyzing the user's own template. Its first rows look like this:

| idx | Type | Position | Use |
|---|---|---|---|
| [idx] | TITLE (1) | y=[Y]" | Slide title |
| [idx] | BODY (2) | y=[Y]" | Subtitle/description |